**Two ways an MCP client keeps cached lists current**

A client on a long-lived connection benefits from learning at once that a cached list is out of date. A client on a stateless transport, or one trying to cut needless polling, benefits from knowing how long a response can be considered fresh. The Model Context Protocol (MCP) proposal SEP-2549 treats these as separate needs. Server-pushed `list_changed` notifications cover the first, and the `ttlMs` time-to-live field, in milliseconds, covers the second, so the TTL was added without removing notifications. SEP-2549 dates from 2026-04-09 and has Final status; later protocol changes are found in the current specification.